**My PHP poller filters Safety Cases by customer and returned nothing for one of them. Can I trust that empty list?**

Not completely. When you hold a customer's bucket under Enterprise Frontier Safeguards (EFS), adding their user profile ID as the `user_profile_id` query parameter narrows the poll to that customer, but the filter can miss a Safety Case. To verify, list Safety Cases without the filter and compare the customer's ID with `transcripts[].user_profile_id`. The names vary by SDK:

| Language | Query parameter | Field to match |
| --- | --- | --- |
| PHP | `userProfileID` | `transcripts[].userProfileID` |
| Java | `userProfileId` | `transcripts[].userProfileId` |
| C#, Go | `UserProfileID` | `Transcripts[].UserProfileID` |

A matching case can still list other customers' messages, so remove those before you show it to the customer.